Claude Haiku 5.5's thinking mode is adaptive, and it is on by default. The model, called with the ID `claude-haiku-5-5` on the Claude API, works out for each request when to think and how much thinking the request gets. Developers steer the depth of that thinking with the `effort` parameter, which defaults to `medium` on the Claude API. Thinking effort is one of the factors behind actual latency, together with prompt length and output length.